In-person demand for Code with Claude ran far beyond what Anthropic had expected, by the company's own account. Wanting to give more people access to the event experience, Anthropic responded by scheduling a second day just for independent developers and early-stage founders. That added day, set for May 7, 2026, was called Code with Claude: Extended San Francisco.